**Code review: a version check for mobile chat search (Claude Enterprise with CMEK, Python)**

An IT team at an organization that uses Claude Enterprise with a customer-managed encryption key (CMEK) wrote this Python helper. It flags phones whose searches send typed terms in the request URL, where they might be recorded in logs outside the organization's key.

```python
def terms_in_url(version):
    major, minor = (int(p) for p in version.split("."))
    return (major, minor) < (1, 260916)
```

**Problem 1: one threshold for two apps.** Version 1.260916 is the cutoff for Claude for iOS only. Claude for Android keeps chat search terms out of the URL from 1.261123 onward, so an Android build between the two numbers passes this check while still sending terms in the URL.

**Problem 2: the name promises too much.** Updating the apps fixes chat search and nothing broader. Search boxes that look up projects, artifacts, or members by name send typed terms in the URL on the web and in the apps, and the search panel in the mobile apps' side menu is one of them. A `False` from `terms_in_url` would read as "no search on this phone does that", which the version number can't establish.

**Problem 3: implied completeness.** Name-lookup boxes and chat search in older mobile versions are examples of searches that behave this way, not a full inventory.

Suggested revision, for version strings in the same two-part form:

```python
FIXED_IN = {"ios": (1, 260916), "android": (1, 261123)}

def chat_search_terms_in_url(platform, version):
    """Chat search only. Name-lookup boxes are a separate case."""
    major, minor = (int(p) for p in version.split("."))
    return (major, minor) < FIXED_IN[platform]
```

A `True` result means that the app should be updated: to 1.260916 or later on iOS, and to 1.261123 or later on Android.